An owner who wants to know that payroll is covered, close a shortfall if there is one, and then get the run ready needs three jobs done in sequence. Forecasting cash goes to a skill called cash-flow-snapshot, ranking and drafting overdue-invoice reminders goes to invoice-chase, and timesheets, anomaly flags and staging go to payroll-prep. The skill that links them is plan-payroll, found in Anthropic's Small Business plugin in the GitHub repository anthropics/knowledge-work-plugins. It stops short of submission, which the owner performs.